User message, system message, end of list: that is one valid sequence for a Claude API conversation in the Anthropic C# SDK. User message, system message, assistant turn is the other. A system entry that follows an assistant turn, or one that has a user message after it, falls outside the rule. The entry this ordering applies to is `SystemMessageParam`.

```csharp
messages.Add(new UserMessageParam { Content = "Check the tests next." });
messages.Add(new SystemMessageParam { Content = "From now on, keep comments brief." });
// Next entry, if any:
messages.Add(new AssistantMessageParam { Content = reply.Content.Select(b => new ContentBlockParam(b.Json)).ToList() });
```